Telling Claude Sonnet 5.6 that it has about 40,000 tokens for a multi-step research job takes one request field and one header. The field carries `type` (always `"tokens"`) and `total`, which must be at least 20,000. It is named `output_config.task_budget`, and the Messages API requires the beta header `task-budgets-2026-03-13` alongside it. This beta feature, called task budgets, is advisory and limited to select models. Here it is with the Python SDK:

```python
client = anthropic.Anthropic()

with client.beta.messages.stream(
    model="claude-sonnet-5-6",
    max_tokens=64000,
    output_config={
        "effort": "high",
        "task_budget": {"type": "tokens", "total": 40000},
    },
    messages=[
        {"role": "user", "content": "Compare these logging libraries and recommend one."}
    ],
    betas=["task-budgets-2026-03-13"],
) as stream:
    response = stream.get_final_message()
```